**If a task takes several tools in a row, I have to hard-code the order myself, right? Like call A, then B, then C?**

Not in the example from Claude Academy's "Claude with Amazon Bedrock" course. The Python code there lists three tool schemas, routes tool names to functions, and loops until the stop reason is no longer `"tool_use"`. In that example, Claude split the request into logical steps automatically and explained its plan before executing each tool call.

The request was "Set a reminder to go to the doctor. The appointment is in 100 days". From that one message came a workflow of multiple calls: `get_current_datetime` for today's date, `add_duration_to_datetime` to move 100 days ahead, and `set_reminder` to finish.